**A `self_hosted` environment leaves MCP connectivity untouched**

A `self_hosted` environment in Claude Managed Agents (beta) settles one matter: the agent's tool calls execute on infrastructure you operate. It has no say over the route Anthropic takes to MCP servers inside your network. That route belongs to a different feature, MCP tunnels. Because neither feature depends on the other, you can self-host with no tunnel, run a tunnel while sessions stay in Anthropic's cloud sandboxes, or adopt both.